An engineer upgrading from Claude Opus 5 to Claude Opus 5.5 needs a second document, because Anthropic describes each version in a card of its own. The link ending in `opus-5-system-card` (https://www.anthropic.com/claude-opus-5-system-card) covers version 5, and the one ending in `opus-5-5-system-card` (https://www.anthropic.com/claude-opus-5-5-system-card) covers version 5.5. Their titles are Claude Opus 5 System Card and Claude Opus 5.5 System Card.